Classification is the task type that ticket routing belongs to. Claude analyzes what a support ticket says and places it in one of a set of predefined categories, meaning categories the developer has fixed ahead of time. Those categories can rest on the issue type, the urgency, the expertise required or other relevant factors. Anthropic's example prompt classifies by intent, and its three labels are `Support, Feedback, Complaint`, `Order Tracking` and `Refund/Exchange`.